`PermissionPolicy`, a field of `anthropic.BetaManagedAgentsAgentToolsetDefaultConfigParams` in the Go SDK, sets the default permission policy of the agent toolset in Claude Managed Agents (beta). Its value is the union `anthropic.BetaManagedAgentsAgentToolsetDefaultConfigParamsPermissionPolicyUnion`. The auto policy is picked by filling that union's `OfAuto` variant with a pointer to an empty `anthropic.BetaManagedAgentsAutoPolicyParam`. The enclosing struct then serves as the toolset's `DefaultConfig`.

```go
DefaultConfig: anthropic.BetaManagedAgentsAgentToolsetDefaultConfigParams{
    PermissionPolicy: anthropic.BetaManagedAgentsAgentToolsetDefaultConfigParamsPermissionPolicyUnion{
        OfAuto: &anthropic.BetaManagedAgentsAutoPolicyParam{},
    },
},
```